Layerz: Financial Models is a plugin listed in the Claude marketplace at claude.com/marketplace/plugins/layerz. With it, an agent builds budgets, forecasts, business plans and cash flow plans. The agent does not only produce these documents once; it keeps them as live financial models. The listing names four kinds of components that make up such a model: items, formulas, dependencies and scenarios.